Skills under `/workspace/skills`, repos, mounted files, memory stores and the files in `/mnt/session/outputs` can all be reviewed in one place for a Claude Managed Agents session. The memory stores are shown with the memory changes made in that session. A Developer or Admin reaches this view by opening the session in the Console session viewer, pressing `d` to bring up the Inspector side panel, and selecting the **Resources** tab.